The InvokeModel API of Amazon Bedrock, whose supported models are listed under `bedrock-runtime`, takes the opt-in for per-message effort in the request body. Per-message effort is the beta that lets a `system` message change Claude's effort level for later turns. Place `mid-conversation-output-config-2026-07-01` in the body's `anthropic_beta` array instead of sending it as a beta header. The relevant part of the JSON body looks like this:

```json
{
  "anthropic_beta": ["mid-conversation-output-config-2026-07-01"]
}
```